The accounts component of the Realize Plugin for Claude discovers Realize accounts and captures the `account_id`, the identifier of an account. Every other Realize MCP tool requires that value. For this reason the plugin's listing in the claude.com marketplace states that accounts must run before any campaign query or report query is made through the plugin.